Handing off a task in Claude Desktop means, by Anthropic's account from June 22, 2026, that Claude carries it through to a finished deliverable. The research draws on approved sources, the work uses files that are already on the device, and results appear once the job is complete. The surface of the app that works this way is called Claude Cowork.